**"I watched it run this morning"**

A bicycle manufacturer's developer is assembling examples of good prompts from colleagues' work. She saw a teammate finish a session on his laptop hours ago and copied the ID carefully, yet the Compliance API replies with a 404:

```text
Local session not found.
```

A recent session with a correct ID can still be unreadable. When zero data retention is in effect for a local session (one that runs on a user's machine), both `GET /v1/compliance/apps/sessions/local/{session_id}` and `GET /v1/compliance/apps/sessions/local/{session_id}/messages` return this `not_found_error`. The wording is identical to the reply for a session that never existed, so the response cannot confirm that zero data retention is the cause. An organization the key cannot read and expired retention produce the same message.

She can look for the ID in `GET /v1/compliance/apps/sessions/local`. The error has no transient form, so repeating the request will not help.